Enterprise-managed authorization, announced by Anthropic on June 18, 2026, changes how Model Context Protocol (MCP) connectors get turned on in Claude. Until then the process required action at two steps. First an admin enabled the connector for the organization, and then every individual user authorized it themselves. The feature streamlines the second of those steps, the per-user authorization.